**PDF summarization with Claude**

PDF summarization with Claude means uploading a PDF document and receiving a summary of it. The benefit is that a long document becomes easier to digest without reading everything in it. A reference answer in the evaluation set of the July 2024 Claude Cookbook guide "Retrieval augmented generation" describes this use of Claude.